A developer writing a tutoring chat app in TypeScript tears down and rebuilds the whole conversation whenever one reply fails. She also sees an occasional unhandled exception when a student leaves right after an error.

Her app uses a streaming input session in the Claude Agent SDK, where she keeps sending messages into one session. Such a session stays alive after an error result, so she can keep sending messages without rebuilding anything. The exception is a session crash, after which this no longer holds.

The stray exception has a separate cause. In TypeScript, the loop over `query()` in a streaming input session throws when the last response ends in an error result. If cleanup or other code must run afterwards, she needs to wrap that loop in a try block.